**In the Zoom Windows Meeting SDK, I believe the basics like audio, chat and recording are each one getter away from the meeting service. Is that so?**

That's right. From `IMeetingService`, `GetMeetingAudioController()` gives audio control and `GetMeetingVideoController()` gives video control. Screen sharing comes from `GetMeetingShareController()`, chat from `GetMeetingChatController()` and recording from `GetMeetingRecordingController()`. For the people in the meeting, use `GetMeetingParticipantsController()`, and for the waiting room use `GetMeetingWaitingRoomController()`. Breakout rooms take one extra step. You call `GetMeetingBOController()` first, then a `GetBO*Helper()` method on the result, such as `GetBOCreatorHelper()` for creating rooms.